**Q: I'm streaming `/v1/sessions/{session_id}/events/stream` in Claude Managed Agents and I only see bits of what my subagents do. Am I dropping events?**

No, that stream is condensed by design. In Claude Managed Agents (beta), the session-level event stream at `/v1/sessions/{session_id}/events/stream` is considered the primary thread. It summarizes activity across every thread in the session. For subagents, it shows when their work starts, when it ends, and blocking events such as tool permission requests. Their full activity is left out of it. Each agent in a multiagent session works in its own session thread, so go to that subagent's thread when you need to examine what it did.